An e-bike maker's firmware lead remembers a useful Claude Code conversation from long ago and asks a developer to find it. Even with no date filter, the export does not contain it. Another conversation does appear, but with gaps.

The export uses `GET /v1/compliance/apps/sessions/local`, the Claude Enterprise Compliance API list of local sessions, which are conversations run on users' machines. It includes only sessions with at least one captured call (a Claude API request recorded server-side). A session that ended before capture started for the organization is not listed, so if the remembered conversation is that old, no query returns it.

Being listed does not guarantee complete content either. Some messages in a listed session can be marked as unavailable, for example when Anthropic's data-handling policies withhold their content. The export should display those messages as unavailable and keep going.